**Our batch jobs on Claude Opus 5.5 produce outputs well past 128K tokens using a beta header. Will that carry over if we switch to Claude Fable 5.2?**

Don't count on it. The header you're describing is `output-300k-2026-03-24`, a beta feature of the Message Batches API that raises the output limit to 300k tokens, and Claude Fable 5.2 is not among the models listed for it. The listed models are:

- Claude Opus 4.6, Opus 4.7, Opus 4.8, Opus 5, and Opus 5.5
- Claude Sonnet 4.6, Sonnet 5, and Sonnet 5.5
- Claude Haiku 5.5

Claude Fable 5.2's stated max output is 128K tokens, the synchronous Messages API limit. Batch jobs that depend on outputs up to 300k tokens should stay on Claude Opus 5.5 or another model from that list.